**Off by default, on where approved**

An organization may want Claude absent from every Slack channel that hasn't been approved. The "off" part happens in claude.ai: an Owner disables the switch atop the **General** tab of the **Slack** page in Claude Tag settings, then resets every workspace and channel with a setting of its own, which would otherwise remain on. The "on" part comes from the approval system, which sets up approved channels with `"enabled": true` through the Claude Tag API, in beta for Claude Enterprise. This procedure alone doesn't cover shared channels, channels with guests, or one-to-one DMs.